**`vault_ids` and session update**

Session update in Claude Managed Agents (beta) does not accept `vault_ids`, the field that names the vaults (credential stores) a session uses. The SDK docstring for the field reads "Not yet supported; requests setting this field are rejected". The field works at session create time, which makes creation the moment to list every vault that the session is going to need.